**Filenames matter, right? I'm scripting Secret creation for a Claude Enterprise MCP tunnel on Kubernetes and want the exact keys for every certificate option.**

Each certificate option has its own Secret with its own keys:

- Setup token: Secret `tunnel-setup`, with the key `setup-token`.
- Your own CA (certificate authority): Secret `tunnel-ca`, with `ca.crt` and `ca.key`.
- Your own server certificate: Secret `tunnel-tls`, with `tls.crt` and `tls.key`.

Whichever one you need goes in the install's namespace. The setup steps call that namespace `mcp-tunnel`; if your install uses a different name that contains `mcp-tunnel`, use that name as the namespace too. For example, from the directory that holds the server certificate and its key:

```bash
kubectl -n mcp-tunnel create secret generic tunnel-tls \
  --from-file=tls.crt --from-file=tls.key
```